**Worked example: a live broadcast run through the Brightcove MCP server**

Suppose a producer is preparing a live stream and has connected Claude to a Brightcove account through the Brightcove MCP server, which exposes roughly 460 tools across the Brightcove platform. The scenario is illustrative, and each step draws on a capability from the plugin's Claude marketplace listing.

*Before the broadcast.* The producer asks Claude to set up a live job and a schedule, both of which the server can create and manage. Next comes a player and an embed, which the server can create and configure. According to the listing, tools that change or delete data are marked as destructive, so the assistant requests confirmation before running any such tool.

*During the broadcast.* The producer asks about the audience, which calls on the server's ability to query video and account analytics. Listed tools in this area include `analytics_get_realtime_viewers`, `analytics_get_account_ccu`, `analytics_get_live_events` and `analytics_get_live_timeseries`. The listing states that read-only tools run immediately.

*Afterward.* For a review of results, the listed tools include `analytics_get_summary`. Ad-related figures have their own SSAI tools: `analytics_get_ssai_impressions`, `analytics_get_ssai_ad_requests` and `analytics_get_ssai_session_summary`.

*Library work.* The producer then has Claude start an ingest for a highlights video and monitor it. Captions, audio tracks and metadata can be managed through the same server. To file the video, the producer relies on the server's support for searching, creating and updating videos, playlists, folders, labels and custom fields.